**Is Terraform import for Claude Tag limited to channels?**

*Question: I thought only Slack channels could be imported and workspaces had to be retyped setting by setting. Did I get that wrong?*

Workspaces can be imported too, by the same steps as channels. Write an `import` block whose `to` is an `anthropic_beta_claude_tag_slack_workspace` address, such as `anthropic_beta_claude_tag_slack_workspace.main`. For `id`, use the `slws_` ID that the List Slack Workspaces endpoint returns.

From there, run `terraform plan` with `-generate-config-out` so that Terraform writes a resource block with the stored settings. Review it, run `terraform apply`, and then delete the `import` block if you like. Importing keeps the stored settings, whereas a hand-written resource's first apply irreversibly clears whatever `settings` omits. The Claude Tag API behind Anthropic's provider is in beta, for Claude Enterprise organizations only.